Lifesight's connector for Claude supports four kinds of budget-planning work: comparing budget scenarios, forecasting outcomes, creating scratch optimizations and saving named plans when the user requests it. Lifesight, a marketing measurement platform, states a firm limit on all of them: "These actions do not transfer money, make payments or change spending on advertising platforms."